**Same field names, tighter limits: domain lists in Managed Agents**

The fields `allowed_domains` and `blocked_domains` serve both domain filtering on the Messages API server tools and the `web_search` and `web_fetch` entries of the Claude Managed Agents (beta) agent toolset. Managed Agents differs on size and on paths. Each list is capped at 64 domains. A domain listed for `web_fetch` cannot include a path, so `example.com/*` must be written as `example.com`. A `web_search` domain may still carry a path suffix such as `example.com/blog`.